**EFS eligible and Configure controls in the Claude Console**

**EFS eligible** and **Configure** are Claude Console controls used by platforms that offer Enterprise Frontier Safeguards (EFS) to their customers. If **EFS eligible** is missing, check that you have the Organization Admin role and that your organization accepted the EFS terms. When both are true, ask your Anthropic account team. If **Configure** is missing from the **Programs** page, check your access to EFS.